**Decision guide: which entry types belong in `allowedMcpServers`?**

Claude Code's MCP allowlist accepts three kinds of entry: `serverUrl` (a URL pattern), `serverCommand` (a command with its arguments) and `serverName` (the name a server is configured under). The mix you choose decides what can load. The outcomes below apply to servers subject to the allowlist check; exempt servers, such as those in `managedMcpServers`, aren't affected.

| You want | Use | Consequence |
| :- | :- | :- |
| Approved remote servers and no local ones | Only `serverUrl` entries | Stdio servers are blocked whatever command they run |
| Approved local servers and no remote ones | Only `serverCommand` entries | HTTP servers, for example one named `my-api`, are blocked |
| Approved servers of both types | `serverUrl` and `serverCommand` entries | Each type must match its own kind of entry |
| A filter on names alone | Only `serverName` entries | Commands go unrestricted |

**When names are too loose.** A list such as `[{ "serverName": "github" }]` admits an HTTP server named `github`, and equally a stdio server named `github` that runs any command at all.

**When to add a URL.** For HTTP and SSE servers, a name match is valid only while the allowlist has zero `serverUrl` entries. Adding the first URL pattern closes the route by which a user gives an unlisted remote server an allowed name.

**When names become useless.** Once the list contains both URL and command entries, leave `serverName` out of it. Remote servers are then judged by URL and stdio servers by command, so a name entry has no server left to match.